Letting Claude act on web pages doesn't mean giving up control of what happens there. When a step in the browser counts as sensitive, Claude checks with the user first, and the user chooses whether to approve or deny that particular action. Asking first is the default in Claude in Chrome, the product that lets Claude work on websites in the Chrome browser, and the choice is offered action by action.